**Getting token counts per linked customer from code**

Suppose a platform wants its back end to report how many tokens each customer consumed, without anyone opening the Claude Console. Under Anthropic's linked billing beta, every paying customer organization has its own user profile, so splitting usage by profile gives one set of figures per customer. The field to group on is `user_profile_id`, and tokens are what come back from the usage endpoint. Both belong to the Usage and Cost Analytics API, which carries beta status as well.